**Q: Updating a Managed Agents session to add `docs.example.com` to a web tool's `allowed_domains` got rejected with a 400. The environment already allows `example.com`. Why?**

The subdomain isn't covered. An `allowed_hosts` entry matches one exact host unless it starts with `*.`, so `docs.example.com` is not within `["example.com"]`.

Since October 7, 2026, with `limited` networking in Claude Managed Agents, every entry in an enabled web tool's `allowed_domains` has to be within the environment's `allowed_hosts`. Creating a session fails with a 400 error when an entry isn't, and so does a session update that adds such an entry. Either add `docs.example.com` to `allowed_hosts`, which also opens that host to the sandbox, or remove the entry from `allowed_domains`.